A reporting analyst is often asked who owns an account, what something is currently worth, or which report to run. He wants to know which portfolio lookups Claude would have if his firm added the Orion plugin.

The Orion plugin for Claude lists nine tools for Orion Connect, Orion's portfolio accounting solution. Three have reports in their names:

- `orion_connect_list_reports`
- `orion_connect_get_report_parameters`
- `orion_connect_generate_report_rb3`

Five name households or accounts:

- `orion_connect_search_households`
- `orion_connect_search_accounts`
- `orion_connect_list_household_accounts`
- `orion_connect_get_household_address`
- `orion_connect_lookup_account_owner`

The ninth is `orion_connect_get_current_value`. All nine share the `orion_connect_` prefix, which separates them from the plugin's ten tools for Redtail, Orion's CRM. The analyst can check his common requests against these nine names.